An agent that migrates a large warehouse-management codebase works for hours. Its author loads every design note and earlier finding at the start, and the context window fills long before the job ends.

Claude Platform's memory tool supports a different pattern, called just-in-time context retrieval. The agent does not begin with all relevant information in context. It writes what it learns into memory files as it goes and reads a file back when that file is needed. Notes on the billing module can stay in storage while the agent works on shipping labels. The active context then holds the current task, which matters most in long-running sessions that would otherwise overwhelm the window.

Setup has two parts: add `{"type": "memory_20250818", "name": "memory"}` to `tools`, and write a client-side handler that performs the requested file operations under `/memories`. All Claude 4 and later models support the tool.